**Added custom `instructions`, now compaction ends with `tool_use`**

*It summarized fine with defaults. I only added a line about preserving file paths.*

That line probably became the entire prompt. In Claude's on-demand compaction beta (`compact-2026-09-04`), custom `instructions` are not appended to the server's summarization prompt; they replace it whole. The compaction request still carries the conversation's `tools`, so your text has to ask for text only and no tool call itself, as well as describing the summary you want. A `tool_use` stop gives you a 200 with empty `content` and no `compaction` block. To go back to the server's prompt, omit `instructions`. A blank value has the same effect, because it counts as absent.